To save time, Marcus on a customer success team plans to paste a client's Verification Portal link into a group chat with a dozen people, assuming that only the intended client could use it.

That assumption is wrong. The link comes from the Claude API's Create Action URL endpoint (`POST /v1/user_profiles/{user_profile_id}/action_urls`), which returns a `UserProfileActionURL` object. Its `url` field is the link to give to the person who takes the action, and anyone who holds that URL can open it until the time in `expires_at`. Everyone in the chat would be able to open it during that period. Marcus should send the `url` value directly to the end customer whom the user profile represents. The links look like this:

```
https://platform.claude.com/user-profiles/enrollment/M3J0bGJxZ2ppMnptbnB1
```